**Q: Old habit: I end every listing with `| jq -r ... | head -5`. Does Anthropic's `ant` CLI have a tidier way to get five agent IDs?**

Both pipes can go. On a list command, `--transform id -r` prints bare IDs, one per line, and `--max-items N` bounds the number of results:

```sh
ant beta:agents list --transform id -r --max-items 5
```

That output is ready for `xargs`, for instance to retrieve each Claude Managed Agents (beta) agent in turn:

```sh
ant beta:agents list --transform id -r --max-items 5 \
  | xargs -n1 ant beta:agents retrieve --agent-id
```

Be careful not to reach for `--limit` as the cap. List endpoints in `ant` paginate automatically, and `--limit` sets only the server page size, whereas `--max-items` caps the total.